Trimming an old tool result and then resending the transcript to Claude Fable 5.1 leaves every later `thinking` block describing a conversation that no longer exists. If the Claude API enforces its preserved-thinking check and the application has not chosen to have such blocks dropped, the request is rejected. The same stale block fails again on each later request that replays it. That rejection, the check's default result, is a 400 error.